**What loads, shows and exists in Claude Code 2.1.319: a comparison by condition**

Claude Code 2.1.319 attached conditions to some content that a session picks up, changed how certain links appear in VS Code, and removed two tools. The table compares the outcomes.

| Item | Condition | Outcome in 2.1.319 |
|---|---|---|
| `extraKnownMarketplaces` from an `--add-dir` directory | That directory's own trust dialog | Contributed only once the dialog has been accepted |
| `enabledPlugins` from an `--add-dir` directory | The same dialog, in interactive sessions | Contributed only once the dialog has been accepted |
| Skills in `.claude/skills` folders below the starting folder | Bash sandbox on | Loaded only if you start Claude Code there or `/cd` there |
| Links in Claude's replies in VS Code | They point at Claude sign-in, connector or API addresses | Shown as text with the address, not opened in the browser |
| `shortcuts_list` and `shortcuts_execute` | None | Removed from the built-in Claude in Chrome tools |

The first two rows differ in scope. The trust requirement for `enabledPlugins` is stated for interactive sessions, while the one for `extraKnownMarketplaces` carries no such limit. The third row covers nested skill loading and is tied to the Bash sandbox being on.

The two removed tools listed and started shortcuts saved in the extension.

VS Code also received an improvement for large workspaces. The chat panel's diagnostics tool now leaves out files that have no problems, returns compact JSON, and accepts an optional minimum severity.